Two colleagues at a marketing agency disagree about where to begin. One wants to start from the job that account managers need done, and the other from the apps already hooked up to Claude.

Anthropic's "The Complete Guide to Building Skills for Claude" treats both as valid ways to design a skill (instructions for Claude kept in a SKILL.md file) and calls them problem-first and tool-first. Its analogy is Home Depot. A shopper might walk in saying "I need to fix a kitchen cabinet" and have an employee point to the right tools. Another might pick out a new drill and ask how to use it for a specific job.

According to the guide, most skills lean one direction, and knowing which framing fits the use case helps in choosing the right pattern. The colleagues should settle that question before picking one of the guide's five patterns.